**Q: Two odd results installing Claude Code plugins lately: one install failed outright over a git submodule, and another finished with a warning where I used to see success. What triggers each?**

Both trace to Claude Code 2.1.323 (November 12, 2026). It changed marketplace and plugin installs to fail when a git submodule isn't on the commit that its repository records, which explains the first result. It also changed `claude plugin install` and `/plugin` to show a warning instead of success when a plugin's install command writes to stderr, the standard error stream. So the failure points to a submodule on the wrong commit, and the warning means the install command produced stderr output.